Fans ask a cricket-statistics app for everything from a final score to a multi-season comparison. The app reaches Claude on Amazon Bedrock, not bedrock-runtime, and its developer has penciled in Claude Sonnet 5.6 for a model that reasons only when a question calls for it.

The feature is adaptive thinking, where Claude decides per request whether to think and how long. Amazon Bedrock offers it through the Messages API on these models:

* Claude Sonnet 5.5 and 5
* Claude Opus 5.5, 5, 4.8 and 4.7
* Claude Haiku 5.5
* Claude Fable 5.1 and 5
* Claude Mythos 5.1 and 5

Claude Sonnet 5.6 isn't listed there, and neither are Sonnet 4.6, Opus 5.6, Opus 4.6, Fable 5.2 or Mythos 5.2. The developer can pick Claude Sonnet 5.5 and set `thinking` to `{"type": "adaptive"}`, or use Amazon Bedrock (bedrock-runtime), which does list Claude Sonnet 5.6.